**`{ agent = { ... } }` and `{ self = {} }` entries in Anthropic's Terraform provider**

`{ agent = { id = ..., version = ... } }` is how a list entry points at an agent in the Anthropic Terraform provider's multiagent settings. It is valid in two lists under an agent's `multiagent_20261001` object: `subagents.enabled.predefined_agents`, the agents available for delegation, and `workflows.enabled.predefined_agents`, the agents a workflow can use. `{ self = {} }` is a separate entry form, and it allows the agent to delegate to copies of itself.

```hcl
multiagent = {
  multiagent_20261001 = {
    subagents = {
      enabled = {
        predefined_agents = [
          { agent = { id = anthropic_beta_agent.editor.id, version = anthropic_beta_agent.editor.version } },
          { self = {} },
        ]
      }
    }
  }
}
```